**Q: Two cost numbers per row, and they disagree. Which is "real"? I want the one that equals our bill.**

Neither is guaranteed to equal your bill. In the Usage and Cost Analytics API's beta cost report by claude.ai project and project tag for Claude Enterprise, the two fields measure different things. `list_amount` prices the usage at list prices. `amount` is the cost once discounts are applied, but before any credits. A row with `list_amount` of `"96000.000000"` and `amount` of `"86400.000000"` (both in cents) means $960.00 at list and $864.00 after discounts.

When you charge departments for their projects, use `amount`. Expect that it might not match your invoice.